**Matching the managed policies' limits by hand**

A car-wash chain's review-reply tool is moving from the `AnthropicLimitedAccess` managed policy to a custom IAM policy for Claude Platform on AWS. The developer's first draft lets the role request identity tokens for any purpose, which is looser than before.

`AnthropicLimitedAccess`, `AnthropicFullAccess` and `AnthropicReadOnlyAccess` allow `sts:GetWebIdentityToken` only when the platform's gateway makes the call and names one of Anthropic's two audiences. Two conditions reproduce that:

```json
{
  "Effect": "Allow",
  "Action": "sts:GetWebIdentityToken",
  "Resource": "*",
  "Condition": {
    "StringEquals": {
      "aws:CalledViaLast": "aws-external-anthropic.amazonaws.com"
    },
    "ForAnyValue:StringEquals": {
      "sts:IdentityTokenAudience": [
        "https://api.anthropic.com",
        "https://platform.claude.com"
      ]
    }
  }
}
```

The `aws:CalledViaLast` check identifies the gateway, and `sts:IdentityTokenAudience` restricts who the token is for. The custom policy must still allow `sts:TagGetWebIdentityToken` as well.